**Leaving a task running on a Windows remote machine**

*My build box runs Windows, and I reach it with an SSH session from Claude Desktop. Can I kick off a long Claude Code job and disconnect, or do I have to stay connected?*

That depends on the SSH server installed on the Windows machine. With Microsoft's OpenSSH Server 9.5, the task keeps running after the connection closes.

For any other version, or a different SSH server, keep Claude Desktop connected for as long as the task runs. The exception is when you know that the server lets a program outlive the connection that started it. Whichever server you use, a restart of the Windows machine stops the task.